Feature support is documented twice for Claude on Google Cloud, once on the page for Claude Models on Google Cloud (Anthropic managed) and once on the page for Claude Models on Google Cloud (Google managed). A second view is organized by feature: every feature page reached from the Features overview has an **Availability** section to consult, which names each offering that supports the feature.